The tool-use recap prompt asks Claude to report what it did once a task involving tools is complete. It is useful because Claude's latest models might skip a verbal summary after a tool call and proceed to the next action. In the Python SDK, the sample wording can go in the system prompt (tool definitions are omitted here):

```python
import anthropic

client = anthropic.Anthropic()

message = client.messages.create(
    model="claude-opus-5-6",
    max_tokens=1024,
    system="After completing a task that involves tool use, provide a quick summary of the work you've done.",
    messages=[
        {"role": "user", "content": "Check the open tickets and tag the urgent ones."}
    ],
)
```